Showing progress while a long research task runs is done by setting `thinking.display: "updates"`, an option added after Claude Fable 5. It came with three other additions: content provenance, `effort` chosen per message, and `clear_at` system messages scoped to a turn. The same release improved multistep research, long-running agentic coding, vision, computer use, long-context retrieval and work on slides, spreadsheets and documents, with no change in per-token price. That release is Claude Fable 5.1, the previous Fable, which is still served.